A team deciding between the Claude API, Claude Platform on AWS, and Claude Models on Google Cloud (Anthropic managed) for an agent that acts with each user's own credentials will find the needed API on any of them. That API is Managed Agents, the home of vaults, which hold the credentials an end user has for third-party services. On each of these platforms it is a beta that is open to all models.